Pass and warn are two of the results of skill and plugin scanning, the malicious-content check on Claude Enterprise plans. Pass means nothing concerning was found, so the skill or plugin installs normally with no extra message. Warn means Claude couldn't fully verify the item, which may carry risk depending on where it came from. A warned item stays usable behind a caution banner that the user acknowledges before continuing. Review it carefully, and use it only if you trust its source.